**Files moving to and from connectors**

Sending files to connectors and getting files from connectors are governed by two separate settings in a Claude organization. Anthropic's Compliance API lists a change to either one in the `updates` array of a `ClaudeOrganizationSettingsUpdated` activity, available through `GET /v1/compliance/activities`. Each entry gives `previous_value` and `current_value` as booleans that can be null or absent. The getting direction is typed `connector_file_downloads_enabled`, and the sending direction is typed `connector_file_uploads_enabled`.